**Listing says not installed, but I already have this connector. Just add it again?**

*The Claude Connectors Directory shows a connector as not installed even though I use it daily. If I add it again, will it replace the old one?*

Adding it again will not replace the original. When a provider changes the endpoint URL (its MCP server's address) behind a Connectors Directory listing, the listing shows as not installed, while your existing connector keeps running on the earlier endpoint and is labeled as custom. If you add the connector from the directory without removing the original, you end up with two connections: your original one and a new one on the updated endpoint. To have a single connection on the new endpoint, remove the original connector and then re-add it from the directory.